A mobile developer got a thumbs-up on Monday, pushed a small follow-up on Tuesday, and found his pull request short of approvals again, even though an automated account had also approved it.

The check `review-crew / people` in Anthropic's pr-review-crew quickstart explains both surprises. It looks for people whose latest review approves the current head, the pull request's newest commit. Monday's approval was of an older head, so it does not count. The automated account adds nothing, because bots never count. A third rule could affect him later: if a reviewer approves and afterwards requests changes, that request takes the approval back. To pass, he asks a person with write access who wrote none of the commits to approve the head as it now stands.